# What Claude's monthly recap leaves out

The monthly recap, shown on the Reflect page in Claude's Settings, describes how a person has been using Claude. It is offered on Free, Pro, Max and Ultra plans when memory is on, and it draws on recent chats, Claude Code sessions and Cowork tasks in the cloud. Several kinds of activity are deliberately kept out of it.

Three kinds of chat are excluded by design. The first is incognito chats. The second is any conversation that uses a health integration, for example Apple Health or Health Connect. The third is any conversation that used the person's linked accounts in Personal Finance, and for these the titles are omitted as well.

Sessions and tasks have their own list. Claude Code sessions and Cowork tasks that run only on the person's computer are left out. A cloud session is also left out where Anthropic can tell that Claude used a tool on the person's computer, phone or browser. Sessions that use a health integration or linked Personal Finance accounts are excluded too. For all of these conversations and sessions, the time that Claude is open is still recorded.

Difficult or personal subjects are treated differently from these exclusions, because the rule concerns presentation. A recap is designed not to open with sensitive or distress-related topics, and not to itemize them with a count or a percentage. Support resources appear next to the recap where that is appropriate.

The account is a further boundary. Chats from all of a person's devices are included, but someone who holds several Claude accounts gets a separate view in each, covering only that account's activity.